**Q: Two ways to use Claude with Google files now. When should I start in Claude instead of in the doc?**

Anthropic says starting from Claude makes most sense in two situations: when you need a new file, or when your work spans several files. Starting from Claude means using the Google Docs, Sheets, and Slides connectors (in beta as of October 6, 2026), which let Claude create and edit Google files from the chat. The other route is the Claude for Google Workspace add-on, which opens Claude in a sidebar next to the doc, sheet, or deck you have open.